"The agent asks for the stock count, but which piece of code actually fetches it?" A new hire on a florist-wholesale team is reading a Claude Managed Agents setup in which the custom tool's definition holds no key and no implementation.

The answer is the orchestrator: the team's own process that reads the session's SSE stream. It receives `agent.custom_tool_use`, performs the call with its own credentials, and sends the output back as `user.custom_tool_result`. In TypeScript, where `fetchStock` is the team's function:

```ts
for await (const event of stream) {
  if (event.type === 'agent.custom_tool_use' && event.name === 'stock_count' && event.evaluated_permission === 'allow') {
    const result = await fetchStock(event.input) // host's key
    await client.beta.sessions.events.send(session.id, {
      events: [{
        type: 'user.custom_tool_result',
        custom_tool_use_id: event.id,
        content: [{ type: 'text', text: JSON.stringify(result) }],
      }],
    })
  }
}
```

Only allowed calls take this path; `ask` and `deny` are handled separately. The supplier's key stays in that process, out of the agent's container.